Up to 2.5x more output tokens per second is within reach for Messages API requests on the Claude API, provided the model is one of four. Claude Fable 5.2, Claude Mythos 5.2 and Claude Opus 5.5 have the capability with the status "available". Claude Opus 5 has it as a research preview, which takes a beta header (`fast-mode-2026-02-01`) and contact with your account manager. The capability is named fast mode. Here it is in Python with Claude Fable 5.2:

```python
client = anthropic.Anthropic()

response = client.messages.create(
    model="claude-fable-5-2",
    max_tokens=4096,
    speed="fast",
    messages=[{"role": "user", "content": "Write unit tests for this parser"}],
)
```